Each morning, Dmitri picks up yesterday's Claude Code conversation and immediately asks for data from his team's inventory service. It used to fail on the first try, so he got into the habit of making coffee before typing anything.

The inventory tools come from an MCP server, a program that supplies extra tools to Claude. Right after a session is resumed, that server can still be on its first connection attempt when Claude calls one of its tools. Before Claude Code v2.1.284, such a call failed at once with `No such tool available`.

From v2.1.284, Claude Code waits for the server instead, and it returns `No such tool available` only if the tool still isn't available when the wait ends. On a current version Dmitri can ask right away. If the error keeps appearing, `/mcp` shows the server's status.